**My password has an apostrophe and a backslash. How do I write it?**

*Upgrading self-hosted Claude Managed Agents. I use a `key=value` connection string with `sslmode` after the password, and the password is `it's\fine`.*

Quote it and escape both characters. In a `key=value` string, when another key follows `password` or `sslpassword`, the password goes in single quotes, and each quote or backslash inside it gets a backslash in front:

```text
password='it\'s\\fine' sslmode=...
```

Placement matters too. The upgraded server accepts the database password in only three places: after the username in a URL, in the `password` key, or in the `PGPASSWORD` variable. The text `password=` must not appear inside another value. These rules hold whichever release you upgrade from, and the server starts only if your strings follow them.